**Q: Suppose an RFP demands more insurance than I carry. Will the proposal-builder skill have Claude draft the whole response anyway?**

It tells Claude to raise the problem first. The skill, part of Anthropic's Small Business plugin, calls for a go/no-go check, a decision on whether to bid at all, before anything is written. If the owner cannot meet a mandatory qualification, Claude is told to say so immediately. The skill's reasoning is that a full response to an RFP the owner is disqualified from is a wasted evening, and small business owners have none to spare. Its example reads:

```
Go/no-go: This requires a USD 2M umbrella policy and you carry USD 1M. That's
disqualifying unless you can bind additional coverage before the 8th.
Worth checking before I write the rest?
```